**Q: I run an online shop on Klaviyo and heard Claude has a plugin for it. What's it called, and what does it actually cover?**

One option in the Claude plugin marketplace (claude.com/marketplace/plugins) is Klaviyo Skills – Automations.app, which can be added to Claude from its listing. According to that listing, the plugin bundles 12 Klaviyo skills. Their coverage spans ecommerce flows, audiences, consent, email and SMS, signup forms, campaign testing, reporting, deliverability, and read-only API planning. Each skill handles one kind of job. For example, `klaviyo-campaign-drafts` drafts an email campaign or newsletter, `klaviyo-ab-testing` designs and interprets tests, and `klaviyo-deliverability` diagnoses changes in email delivery and engagement.